`requires_action` marks a self-hosted Claude Managed Agents session that has paused for a tool call, and the kind of call determines who ends the pause. Only your code can answer a custom tool call or a request to confirm a tool call. A call that a worker runs, such as `bash`, normally causes no pause. It pauses the session when no worker takes it for about 3 minutes. Your code has nothing to send in that case: keep the stream open, and the turn resumes once a worker runs the call.